**Two files compared: the shared company profile and the `regulatory-legal` practice profile**

The `cold-start-interview` skill of the `regulatory-legal` plugin (anthropics/claude-for-legal) works with two configuration files that differ in reach.

| | Shared company profile | Practice profile |
|---|---|---|
| Path | `~/.claude/plugins/config/claude-for-legal/company-profile.md` | `~/.claude/plugins/config/claude-for-legal/regulatory-legal/CLAUDE.md` |
| Template | `references/company-profile-template.md` in the plugin root | `${CLAUDE_PLUGIN_ROOT}/CLAUDE.md`, used as the section scaffold |
| Reach | Read by the other legal plugins | Specific to `regulatory-legal` |

The shared profile holds practice setting, company name, industry, what the company sells, size, jurisdictions, regulators, risk appetite and escalation names. The skill says these should not be re-asked when the profile exists. Questions such as playbook positions, review framework, house style and supervision model stay with each plugin.

Handling also differs. When the shared profile exists, Claude is told to read it and show a one-line confirmation, to which the user can answer "update" to change it. Once the user confirms, the company questions are skipped. When it is missing, Claude asks those questions, writes the profile and tells the user that the other legal plugins will read it and skip them. The practice profile is written by this plugin's interview, with parent directories created as needed.

A third kind of file is kept out altogether. The skill tells Claude not to read the home-directory `~/CLAUDE.md`, `~/user.md` or other personal memory to pre-populate the interview. Its only inputs are typed answers and documents the user points at or pastes in.